course-routing is a component of Delulus Director, a Claude marketplace plugin for students of the Delulus Productions filmmaking course. Its description says to use it for Delulus Productions course work together with the Delulus Director connector. The kinds of work it names include developing ideas, story and the Beat Map, the Script Draft, characters and Midjourney prompts, acting, and editing.